**Q: Once text starts streaming from the Claude API, I can assume I'll end up with the whole answer, right? My TypeScript app saves whatever it has collected when the stream stops.**

No, that assumption is unsafe. A Claude API stream can be interrupted, and when that happens your application may be holding incomplete content, such as a story that ends in the middle of a sentence. Streaming code written with the Anthropic TypeScript SDK should handle partial responses as a case of their own.

For your app, that means not treating the collected text as finished just because chunks stopped arriving. A complete message ends with a single `message_stop` event. If you use `client.messages.stream()`, the stream's `finalMessage()` method handles completion, error and abort states internally, so awaiting it is a good place to tell a finished response from a broken one.